Thirteen action kinds are gated by human approval in Claude Science, among them running code, granting network access, accessing host files, deleting, calling MCP (Model Context Protocol) tools, dispatching remote compute, and persisting skills. The user sees one approval card per request and can allow the action once, for the project, or always. A single permission screen lets the user review any of those decisions or revoke it. Anthropic calls the component that enforces this the human-approval broker.